Kenji, a platform engineer at an online retailer, keeps a handwritten list of everything a helper would need during an outage: the monitoring tools, three code repositories, and a few procedures. He wants one place that holds all of it for Claude, plus a summary of incidents in the channel each morning.

Claude Tag on-call, available on the Team and Enterprise plans for incident response in Slack, is built this way. An organization's on-call is an Access bundle, which carries the connections, repositories, and skills Claude uses for incident work. Running setup at `claude.ai/oncall` builds the bundle, and it attaches to the channels picked during setup. Afterward it's edited in Give Claude access.

For the daily summary, Kenji schedules a routine in one of those channels. Any routines scheduled there, like a morning incident digest, run alongside the bundle.